**The two-part conciseness pattern for Claude Opus 5**

This pattern keeps Claude Opus 5 brief when the system prompt is long. Part one is a short instruction, here worded for a user-facing multi-turn product:

```text
Keep responses focused, brief, and concise. Keep disclaimers and caveats short, and spend most of the response on the main answer. When asked to explain something, give a high-level summary unless an in-depth explanation is specifically requested.
```

Part two is a short reminder placed near the end of the system prompt:

```text
<tone_preference>
Keep outputs reasonably concise.
</tone_preference>
```

Explicit wording is needed because the model's default responses run longer than those of prior Opus models.